**Cache filename rules for a Claude Code status line script**

The cache filename used by a Claude Code status line script has to meet two requirements. It must stay the same across every invocation of the script within one session, and it must differ from one session to another. The status line is the customizable bar at the bottom of Claude Code, filled by a script that runs frequently. Uniqueness across sessions keeps concurrent sessions in different repositories from reading each other's cached git state. The `session_id` field in the script's JSON input satisfies both requirements.